A record of what users did, which system events occurred, and how data was accessed is available to organizations on the Claude Enterprise plan through audit logs, which capture key information in those three areas. Enterprise also brings custom controls over data retention and System for Cross-domain Identity Management (SCIM). Each is among the security additions that Enterprise makes beyond what the Team plan contains.